`CLAUDE_CODE_DISABLE_WORKFLOWS` is an environment variable that turns off Claude Code's dynamic workflows for a single session. While it is set, `enableWorkflows: true` in a settings file can't bring workflows back. It also works alongside the `disableWorkflows` setting, which turns workflows off for everyone the settings reach: whichever of the two switches workflows off, the other one has no power to switch them on again.